# Tokens in the Zoom Meeting SDK React Native Wrapper

Anthropic's knowledge-work-plugins repository on GitHub contains a Zoom plugin under `partner-built/zoom-plugin`. It is a Claude plugin for planning, building, and debugging Zoom integrations. Among its Meeting SDK materials is a concept page for React Native titled "Auth and Token Model", which describes the tokens used by the React Native wrapper for the Zoom Meeting SDK.

The wrapper works with two kinds of token, and each one goes to a different call.

The first is `jwtToken`, which is passed to `initSDK`. This value is a Meeting SDK JWT, and its purpose is SDK authorization.

The second is `zoomAccessToken`, which is passed to `startMeeting`. The value that belongs in this parameter is a ZAK token, the token used when a host starts a meeting.

| Parameter | Passed to | What it holds | Purpose |
|---|---|---|---|
| `jwtToken` | `initSDK` | Meeting SDK JWT | SDK authorization |
| `zoomAccessToken` | `startMeeting` | ZAK token | Host start |

Where these tokens are created is part of the plugin's security model. Tokens are to be generated server-side only, so the React Native app passes them to the wrapper but does not produce them itself. A companion rule concerns the SDK secret, and the plugin words it without exceptions: "Never ship SDK secret in the app."